**I'm drafting the migration ticket for going from Claude Opus 5 to Claude Opus 5.6 in our PHP backend. As far as thinking goes it's a drop-in swap, right?**

No, put two items on the ticket. They apply whether you move to Claude Opus 5.6 or Claude Opus 5.5.

1. **Default effort.** Claude Opus 5 defaults to `high`, while the newer two default to `medium`. Requests that never set an effort change level with the upgrade, so set the effort in `outputConfig:` wherever you want to keep `high`.
2. **Disabled thinking.** On Claude Opus 5, `thinking: ['type' => 'disabled']` fails only at `xhigh` and `max`. On Opus 5.5 and 5.6 thinking is always on, and that value returns a 400 at every effort.

Search your Anthropic PHP SDK calls for `'disabled'` and drop the argument or replace it with `['type' => 'adaptive']`.